**Resizing and encoding in `pdf_to_base64_pngs`**

`pdf_to_base64_pngs(pdf_path, quality=75, max_size=(1024, 1024))`, from the Claude Cookbook's Python recipe "Using Haiku as a sub-agent," returns a list holding one base64 string per PDF page. After rendering a page as a PIL image, it shrinks the image only if the width or height exceeds `max_size`, using LANCZOS resampling. The image is then saved as PNG into an in-memory `io.BytesIO()` buffer and base64-encoded as a UTF-8 string.

```python
if image.size[0] > max_size[0] or image.size[1] > max_size[1]:
    image.thumbnail(max_size, Image.Resampling.LANCZOS)
image_data = io.BytesIO()
image.save(image_data, format="PNG", optimize=True, quality=quality)
image_data.seek(0)
base64_encoded = base64.b64encode(image_data.getvalue()).decode("utf-8")
base64_encoded_pngs.append(base64_encoded)
```